While writing up how his agency hands finished websites to clients, an account director named Femi notices several things worth fixing. He worries that those ideas will stay in the document and never reach the team's task list. The `/process-doc` skill in Anthropic's Operations plugin, which documents a process as a standard operating procedure (SOP), has instructions for this when a project tracker connector is connected. The skill marks that connector with the placeholder `~~project tracker`. If it is connected, the skill tells Claude to do two things: link the process to related projects and workflows, and create tasks for process improvement action items. For Femi, the handover process would be linked to related projects, and the improvement items would become tasks. Both steps are conditional on the tracker being connected.